**How allowed ranges are written and ordered**

Values such as `192.0.2.0/24`, an IPv4 range, and `2001:db8::/48`, an IPv6 range, show how the Claude API writes the entries of an organization's IP allowlist: as strings in CIDR notation. Their order in the response follows their text. When a Claude Enterprise or Claude Console organization calls the beta endpoint `GET /v1/organizations/ip_allowlist`, these strings come back in an array named `ip_ranges`.